`anthropic_beta_vault` is a data source in the Anthropic Terraform provider, which manages an Anthropic organization and its Claude Managed Agents resources as code. The data source retrieves a vault, an object that stores credentials for use by agents during sessions. The provider's source address is `anthropics/anthropic`. It is in public beta, and Anthropic warns that breaking changes may require updates to a configuration.

```hcl
data "anthropic_beta_vault" "example" {
  vault_id = "<vault identifier>"
}
```